**Invite batch started returning 400 halfway through**

*First 40 invites to our Claude Enterprise org went out fine, then 400s from the Admin API. Doesn't it just add seats to the bill?*

It never does. On a plan with a finite pool of purchased seats, creating an invite when no seat is free fails with a 400 error, and no seat is purchased. An empty pool is the first thing to check here, because each pending invite already holds a seat and your first 40 may have used up what was left.

This differs from rate limiting, which returns 429 Too Many Requests. Seats come back to the pool when a pending invite is withdrawn, when an invite expires, or when a member is removed.